**I'm new to this. I tried filtering my Claude for Government usage request to a couple of organizations and got back "organization_ids[] may only contain this tenant's organizations". What am I supposed to put in that parameter?**

Use the `id` values that the Analytics API itself returns. A response to a tenant usage key (a beta key that reads usage and estimated cost across your tenant's organizations) includes an `organizations` list, and each entry has an `id` and a `name`:

```json
{
  "id": "org_00000000-0000-0000-0000-000000000000",
  "name": "Field Services"
}
```

That entry is shortened to two fields. Copy the `id` of each organization you want into `organization_ids[]` and resend the request. The message comes with a 400 status, and the parameter accepts up to 100 IDs.